**One output token for a quiz answer**

A multiple-choice reply can be a single token on Claude Opus 4.5 (deprecated on Anthropic-operated platforms). The sample result below reads `C`, counts one output token, and stops with `stop_reason` set to `max_tokens`. Two choices in this Python Messages API call produce it: a limit of `1`, and a final `assistant` message that breaks off just ahead of the letter.

```python
import anthropic

message = anthropic.Anthropic().messages.create(
    model="claude-opus-4-5-20251101",
    max_tokens=1,
    messages=[
        {"role": "user", "content": "What is Latin for ant? (A) Apoidea, (B) Rhopalocera, (C) Formicidae"},
        {"role": "assistant", "content": "The answer is ("},
    ],
)
```

That final message is the prefill. Longer answers need a higher token limit.